Arjun's spreadsheet-cleaning agent lost its connection while a long turn was being continued automatically. He wants to retry, and the failed call was the one that started the container.

On a message thread (beta) in the Anthropic TypeScript SDK, trying again after an automatic resume fails, or after leaving its stream, starts the call over, but the thread keeps that call's container. When the call itself started that container, one step comes before the retry: Arjun uses `thread.update()` to set `container` to `null`. If the container has skills, he sets `container` to just `{ skills: [...] }` instead, so the value holds the skills list and nothing else.

He then tries again, passing the call's other params and options once more. Output is billed again on that retry, and tools can run again.